# Clio: Studying AI Usage in Aggregate

Anthropic wants insight into two things: what effects AI systems have in the real world, and what patterns appear in how people use Anthropic's products. It pursues both through aggregated, privacy-preserving analysis of data, carried out in a way that maintains user privacy and keeps sensitive information confidential. "Aggregated" here means that results describe usage combined across many users and inputs.

Clio is one example of this approach. It is a system that allows Anthropic to understand important trends and behaviors without compromising an individual's privacy or a customer's confidentiality.

Two properties shape Clio's output when Anthropic runs it for research or to analyze product usage in aggregate.

The first concerns what Clio keeps. The system anonymizes and aggregates information automatically. It extracts only general patterns and trends, and it omits details that are private or sensitive.

The second concerns what Clio looks at. Every insight focuses on broad, aggregate patterns. In these research and aggregate-usage runs, Clio never analyzes the behavior of a specific individual or a specific customer. A question about overall trends in product use fits this purpose, while a question about what one particular customer did does not.

Both properties are tied to those two uses, research and aggregate usage analysis. Anthropic also operates a different version of Clio to improve its safety systems, and results from that version can be linked back to individual accounts.